**How do I look up one specific organization invite through the Claude API when I only have its ID?**

Call the Get Invite endpoint, `GET /v1/organizations/invites/{invite_id}`. It retrieves a single invite to your organization, identified by the ID that you place in the URL path. For an invite whose ID is `invite_015gWxCN9Hfg2QhZwTK7Mdeu`, the request goes to:

```
GET https://api.anthropic.com/v1/organizations/invites/invite_015gWxCN9Hfg2QhZwTK7Mdeu
```

Get Invite is listed among the beta organization endpoints of the Claude API reference. A successful call returns status 200 with a `BetaOrganizationInvite` object, and the example response includes the invitee's `email`, the `role` and the invite's `status`.